# Tool Defaults in the Bedrock Agent Toolset

The Anthropic Terraform provider, which is public beta software, includes a resource named `anthropic_beta_bedrock_agent` that describes a Managed Agents agent on Amazon Bedrock. An agent's tools are listed in its `tools` attribute, and one kind of entry in that list is the toolset `agent_toolset_20260401`. Its simplest form sets nothing inside the entry:

```terraform
tools = [{ agent_toolset_20260401 = {} }]
```

The toolset has two layers of settings. The first, `default_config`, supplies defaults for its tools. The second, `configs`, holds settings for individual tools such as `write`.

Two optional attributes make up `default_config`. The Boolean `enabled` decides whether tools are enabled and available to Claude by default, and it is true when not specified. That default carries a caveat for later edits. Taking `enabled` out of the configuration keeps whatever value is current, although editing or moving the list entry can reset it.

The other attribute, `permission_policy`, is the default permission policy for tools. A permission policy controls whether tool calls are auto-approved or require confirmation. It offers three optional nested attributes: `always_allow`, `always_ask` and `auto`.

At the per-tool layer, `tools.agent_toolset_20260401.configs.write` has a `permission_policy` of its own, with the same three optional nested attributes, `always_allow`, `always_ask` and `auto`. The schema lists no fields inside any of the three, so there is nothing further to fill in beneath them. The `write` tool also has its own `enabled` Boolean, which overrides the `default_config` setting.